If the AWS credentials behind a generated token for Claude Platform on AWS expire in one hour, the token is capped at one hour, even when you asked for longer. Asking for more than 12 hours does not help either: 12 hours is the upper bound and also what you get by default. The SDK client will not replace an expired token on its own, so the application must create another token and build a new client. These limits apply to short-term API keys.